**We sign client assertions with ES384. Will the Claude sign-in token endpoint take that, and what else does it accept?**

`ES384` is on the list. For signing in with Claude (beta), the discovery field `token_endpoint_auth_signing_alg_values_supported` holds twelve algorithms:

```
ES256, ES384, ES512
ML-DSA-44, ML-DSA-65, ML-DSA-87
PS256, PS384, PS512
RS256, RS384, RS512
```

As for how an app authenticates at the token endpoint, `token_endpoint_auth_methods_supported` names three methods: `private_key_jwt`, `client_secret_post` and `none`. Keep this algorithm list apart from the one for ID tokens. The twelve above concern what your app signs to authenticate itself, whereas `id_token_signing_alg_values_supported` is a separate field containing just `ES256` and `RS256`.